The `name` field of a `PromptArgument`, the type describing one argument that a prompt accepts in the Model Context Protocol (MCP) 2026-07-28 schema, is meant for programmatic or logical use. Past versions of the specification used it as a display name. It still has a display role as a fallback: when the argument has no `title`, `name` is what gets shown. In the argument below there is no `title`, so `code` doubles as the label.

```json
{
  "name": "code",
  "description": "The code to review",
  "required": true
}
```